**`400` and `404` as separate ID verdicts in the Claude Tag API**

`400` says that an `id` sent to the Claude Tag API (beta, Claude Enterprise only) isn't a valid identifier of its kind. `404` covers valid identifiers that lead nowhere for the caller. For a channel or workspace, that means the ID names none of the organization's. For a Bundle, it means the Bundle doesn't exist or belongs to another organization, and a well-formed request receives that `404` even if it contains other errors too.